**Self-test: legal summarization with Claude**

Answer each question before reading the reply beneath it.

**1. Name six categories you might ask Claude to extract from a sublease agreement.**
Parties involved; property details (address, description, permitted use); term and rent; responsibilities (utilities, maintenance, repairs); consent and notices (the landlord's consent and notice requirements); and special provisions (furniture, parking, subletting restrictions).

**2. A firm wants a searchable database of its legal information. Which Claude capability applies?**
Automated metadata extraction. Claude can pull out and categorize parties, dates, contract terms or specific clauses, which makes large document sets easier to search, analyze and manage. Contract management and compliance checks benefit from the same capability.

**3. A summary states the wrong monthly rent. Which success criterion does it fail?**
Factual correctness, which requires the summary to represent the document's facts, legal concepts and key points accurately.

**4. Another summary refers to a statute incorrectly. Which criterion covers that?**
Legal precision. Terminology and references to statutes, case law or regulations must be correct and aligned with legal standards.

**5. Where can you see an example implementation?**
In the summarization recipe of the Claude Cookbook, at https://platform.claude.com/cookbook/capabilities-summarization-guide.

**6. Which kinds of legal work does this use case help streamline?**
Review of contracts, litigation prep and regulatory work are all areas where Claude's summaries can save time.